**Event-Driven Contract (Zoom plugin, Contact Center)**

The Event-Driven Contract is the partner-built Zoom plugin's set of rules for how Zoom Contact Center integrations receive and process events; the plugin is in Anthropic's knowledge-work-plugins repository. It has three rules. Polling should not be the primary strategy. Integrations should subscribe early and keep handlers idempotent, meaning that running a handler again on the same event has no additional effect. Out-of-order or repeated events must be handled safely.